A solo founder has the little server running on her laptop, but nothing from Anthropic ever reaches it. She wants to know where it should live and how Anthropic learns its address.

The orchestrator of the Daytona demo in anthropics/claude-quickstarts, `daytona_webhook.py`, can be hosted anywhere that can serve HTTPS and reach the Daytona API. The README names Fly, Render, or a VM behind a tunnel as examples.

Once it has a URL, she registers that URL in the Console under Manage -> Webhooks for the event `session.status_run_started`, in the same workspace as the self-hosted environment. The Console issues a secret of the form `whsec_...`. She exports it as `ANTHROPIC_WEBHOOK_SECRET`, replacing the `placeholder` value used until registration, and restarts the app.